Oluwaseun writes C++ for a company that processes meeting media. He has two jobs ahead: a program that joins calls with no window on screen, and an application that staff run on their Windows PCs. Both need direct access to the media.

The Zoom plugin's Meeting SDK skill, `build-zoom-meeting-sdk-app`, assigns a platform to each. It describes the Zoom Meeting SDK for Linux as serving C++ headless bots with raw media access, where headless means running without a visible interface. It describes the Windows SDK as serving C++ desktop applications, also with raw media access.

For the windowless program, Oluwaseun starts at `linux/SKILL.md`, the headless bot entry point, then reads `linux/linux.md`. Dependencies, Docker and troubleshooting are in `linux/references/linux-reference.md`. For the staff application he opens `windows/SKILL.md`, with Visual Studio setup in `windows/references/windows-reference.md`.